`quickdesign login`, the sign-in command of the QuickDesign CLI (`@quickdesign/cli`), runs a manual paste fallback in parallel with its browser handshake. While the command is waiting, the browser tab displays the access token in a copy box. The user can paste that token into the same terminal where `login` is running and press Enter, and the CLI accepts it directly. The fallback exists for setups that cannot deliver the token over the loopback handshake: corporate VPNs, containers, remote SSH sessions, and browsers that block HTTPS→localhost. The first path to finish wins, and the CLI cancels the other cleanly.